Several companies already run servers that a Claude API application can plug into for access to their services and tools. The link is made with the Anthropic MCP connector API, and the tools are delivered through the MCP protocol. Because each of these servers was deployed by a company and is accessed remotely, it is called a remote MCP server. Developers should connect only to the ones they trust.